**Questions Small Business Owners Ask About Claude Duet**

*What is Claude Duet?*
It is an Anthropic app, designed around Claude Opus 5.5, in which Claude works as a proactive agent that raises what needs attention and completes tasks it is given.

*Can it help chase unpaid invoices?*
Yes. Using Claude Marketplace connectors and plugins, it can check Intuit QuickBooks or Stripe for invoices that haven't been paid and draft reminders.

*What about payroll and missed messages?*
Claude Duet can prepare and run payroll in Gusto, filling in hours, bonuses, and reimbursements. It can also find Gmail and Slack messages the user missed and help with the replies.

*Has it caught problems for early users?*
Anthropic reported the case of Mya, an early-access tester who had an upcoming call with a potential client. After seeing the call on her calendar, Claude Duet prepared a brief, noticed that the call was right before her flight, and offered to move it. Her reaction was, "I love that proactivity."

*Does Claude Duet have its own usage allowance?*
No. It shares the plan's usage limits with the rest of Claude, though it uses them differently than a typical conversation. Background checks count toward those limits, and larger tasks such as building a deck or a financial model take more model turns and background work.

*Can it sign in to websites with saved logins?*
Anthropic described this ability as "coming soon." With the user's permission, Claude Duet will be able to sign in to sites using logins the user has saved in 1Password.